**Q: Why not use a timestamp for the OAuth state in my Zoom app? It changes every time.**

A timestamp is predictable. The Zoom plugin for Claude (partner-built, in the anthropics/knowledge-work-plugins repository) lists using a predictable state as a common mistake on its OAuth state-parameter page, and its example of the mistake is exactly this approach. An attacker can predict a value such as `Date.now().toString()`. The `state` parameter is there to prevent Cross-Site Request Forgery (CSRF) in OAuth flows, and the page says it should be cryptographically random.

```javascript
// Wrong: predictable state
const state = Date.now().toString(); // Attacker can predict!
```

```javascript
// Correct: cryptographically random state
const state = crypto.randomBytes(16).toString('hex');
```